The new major versions of Anthropic's client SDKs and the ant CLI (command-line interface), released with API version 2026-10-21, carry breaking changes of their own. A breaking change is one that can require existing code to be updated. Anthropic's changelog states that these changes come with the releases "whichever API version you send", so they apply to releases such as Go SDK 2.0.0 and ant CLI 2.0.0 regardless of the API version in use.